**`OrganizationRole` in the `role` field of an invite**

`OrganizationRole` is the type of the `role` field on the Claude API's `OrganizationInvite` object, and it gives the user's organization role. It has nine values: `admin`, `billing`, `claude_code_user`, `developer`, `managed`, `membership_admin`, `owner`, `primary_owner` and `user`. This set is wider than what a caller can request from `POST /v1/organizations/invites`, whose `role` body parameter is limited to `billing`, `claude_code_user`, `developer`, `managed` and `user`, depending on organization type.